A tabletop role-playing site generates villain monologues with Claude Fable 5.2. Its developer assumed that the Claude API would try another model by itself when a prompt got declined, but declined prompts just end there.

Nothing takes over automatically. Refusal fallbacks are opt-in, so when the safety classifiers on `claude-fable-5-2` decline a request that has no `fallbacks` parameter and beta header, the request simply stops with `stop_reason: "refusal"`. The recommended practice is to include both by default. After a policy decline, the API then re-runs the same request on the fallback model inside the same call.

```
anthropic-beta: server-side-fallback-2026-07-01

"fallbacks": [{"model": "claude-opus-4-8"}]
```

The first line is an HTTP header and the second belongs in the request body. This beta is not usable everywhere: the Batches API rejects the parameter, Amazon Bedrock, Vertex AI and Microsoft Foundry do not offer it, and it is not listed for Claude Platform on AWS.